**Q: I wrote one generic function for all six Claude Tag settings. A reviewer says `reply_mode` needs special handling. Is that right?**

Your reviewer is right. `reply_mode`, which controls how Claude takes part in a Slack channel, departs from the other settings of the Claude Tag API (beta, Claude Enterprise only) in three ways:

1. Only channels store it. In a workspace's JSON it's always `null`.
2. It can't be cleared. To restore Claude's default behavior, you store the `automatic` mode.
3. People change it too. A mode that someone picks in Slack or claude.ai replaces the stored one, even in Claude Tag read-only mode.

For your function, that means skipping the setting for workspaces, writing `{"type": "automatic"}` where you'd otherwise clear a value, and allowing for a stored mode that differs from the one you last wrote.